**Microsoft 365 sign-in settings in Claude Desktop on 3P**

An administrator configuring Microsoft 365 sign-in for Claude Desktop on 3P (third-party deployments) finds two settings under Connectors. Signing in to Microsoft 365 with the Windows account is covered by the managed-configuration key `microsoftAuthDefaultAccount`. The Microsoft 365 native sign-in broker is covered by `microsoftAuthBroker`. Both carry the Admin Console badge, which marks them as working with that deployment type in addition to the default ways of delivering a key.